**Four assumptions that fail with Claude Managed Agents sessions**

In Claude Managed Agents, an agent is a persisted, versioned configuration, and a session is a stateful interaction that references it. Two mechanisms adjust a single session: `agent_with_overrides` at creation and `sessions.update()` afterwards. Developers often bring these assumptions to them.

*"A shorter tools list is a stricter one."* The `tools` array sent to `sessions.update()` replaces the old array entirely. When the shorter version drops the toolset's `default_config` and `configs`, or a custom tool's `permission_policy`, the policy goes back to `always_allow` and the web tools are switched on again. Trimming can therefore leave a session more permissive than before.

*"Fixing the session fixes the agent."* A change to tools, MCP servers or permission policies through `sessions.update()` stays inside that session. The agent gains no new version, and the stored agent object reads exactly as it did earlier.

*"A waiting session is an idle session."* The update is available only in the `idle` status, and a `running` session has to be interrupted first. With async tools, a session can report `running` while the agent does nothing except wait for a call. Interrupting it at that point ends that work, so the interrupt has a cost even when the agent looks inactive.

*"An override reaches every agent in a multiagent session."* Overrides passed with `agent_with_overrides` apply to the coordinator and to its `{type: "self"}` copies. A roster agent referenced by ID always runs with its own as-created configuration, whatever the session overrides.